Tool use pricing on the Claude API has three parts. The first is the total number of input tokens sent to the model, which includes the tokens in the `tools` parameter. The second is the number of output tokens generated. The third applies to server-side tools, which can add usage-based charges; web search, for example, charges for each search performed. Client-side tools are priced the same as any other Claude API request.